# Where Claude's tool loop nests inside your application's trace

Your code opens an OpenTelemetry span, say `answer_question`, and inside it calls the Anthropic SDK helper that runs your tools and returns their results to Claude through the Messages API. In the timeline, your span is the root and lasts the whole trace. One level down is a single SDK span that groups the loop. Beneath it, client spans named `anthropic.messages.create` and tool spans named `anthropic.custom_tool_use` appear in sequence. That grouping span is `anthropic.messages.tool_runner`.